**Start from the symptom when the status doesn't change**

After clicking approve on the company login page, a developer at a solar installer returns to claude.ai and finds that the job-scheduling tool still isn't linked. The tool is an MCP server reached from Claude Enterprise through an MCP tunnel. The developer's instinct is to edit URLs one by one until something works.

A correct OAuth setup leaves the connector showing as connected once the member has signed in and approved access. When it doesn't, the next step is to note what happened and find that symptom in the sign-in troubleshooting entries for Claude Enterprise MCP tunnels. Guessing is costly here. Values entered in the **Tunnel OAuth configuration** setting can't be changed later, so correcting one means removing the connector and adding it again, and removal makes each member connect again.